**Q: I'm writing typed wrappers for the Claude API's beta Messages endpoint. Is a message param just user or assistant?**

No, there is a third kind. In the beta Messages reference for `POST /v1/messages`, the endpoint that takes a structured list of input messages and has the model generate the next one, `BetaMessageParam` is a union of three message types: `BetaUserMessageParam`, `BetaAssistantMessageParam` and `BetaSystemMessageParam`. A wrapper that models only the user and assistant variants covers two of the three shapes that a `BetaMessageParam` can take. To match the reference, give your union a system-message branch next to the other two, and handle all three wherever you check which kind of message you have.